How many runs stand behind a benchmark number, and whether a token limit truncated any attempts, both affect how the number reads. In one Anthropic measurement dated September 19 to 20, 2026, three effort settings (`low`, `medium`, `high`) had two averaged runs apiece and `xhigh` had just one. A per-turn limit of 16,384 tokens, matching the one used for Claude Opus 5 in August 2026, ended only 2 attempts early, both at `xhigh`. These are the conditions of the Claude Opus 5.5 figures on Anthropic's SWE-bench Pro subset.